Admin API access from Rust takes an extra installation step beyond the basic Claude API setup. The first two commands below add the beta Anthropic Rust SDK and the `tokio` runtime, and the third enables the `admin` feature for Admin API work:

```bash
cargo add anthropic
cargo add tokio --features macros,rt-multi-thread
cargo add anthropic --features admin
```

The machine needs a C compiler and a Rust toolchain at version 1.94.1 or newer. All use of the `anthropic` crate is asynchronous, as the SDK has no synchronous mode.